**Our analysts want to try Claude for Excel. I figured it would just inherit the ZDR we have on the Claude API. Does it?**

It doesn't. Claude for Excel is not currently eligible for zero data retention (ZDR), so a Legacy ZDR arrangement on the Claude API leaves it uncovered.

Legacy ZDR means that Anthropic doesn't store customer prompts or responses at rest after the API response is returned, except where needed to comply with law or combat misuse. It applies to specific products, such as the Claude Messages and Token Counting APIs for eligible features, and Claude for Excel is listed among those it does not cover. For the most up-to-date eligibility information, refer to your contract terms or contact your Anthropic account representative.